# Diagnosing a Docker MCP tunnel layer by layer

An Anthropic MCP tunnel connects Claude to an MCP server inside a private network over an outbound-only connection. The `/create-docker-mcp-tunnel` command, part of the mcp-tunnels plugin in anthropics/claude-plugins-official, builds one with Docker Compose and manually supplied credentials. Two containers carry the traffic: cloudflared, the tunnel agent, and mcp-proxy, Anthropic's proxy. The command names their logs as the two primary diagnostics:

```bash
docker compose logs cloudflared   # token and edge reachability
docker compose logs mcp-proxy     # config, cert and routing
```

It recommends checking the outbound connection first, then the inner TLS handshake, then upstream routing.

**Outbound connection.** An HTTP 502 with no `request started` entry in the proxy log means cloudflared had not finished registering, or a rolling update was in progress. Wait for four `Registered tunnel connection` lines and retry. An HTTP 500 paired with `No ingress rules were defined` in the cloudflared log means the agent has no local target. Confirm that its service has both `--url http://localhost:8080` and `network_mode: "service:mcp-proxy"`, then run `docker compose up -d`.

**Inner TLS.** The error `tls handshake failed ... unknown certificate authority` shows that the CA is unregistered or revoked on this tunnel, so `data/ca.crt` is uploaded again in the Claude Console. With `tls handshake failed ... bad certificate`, the server certificate has expired or its SAN differs from `*.<tunnel-domain>`, and it is regenerated with the correct `TUNNEL_DOMAIN`.

**Routing.** A proxy log line of `no route for host`, which the caller sees as `502 No route configured for host`, points to a missing or wrong `tunnel_domain`. The value must be the exact domain on the tunnel detail page, and the proxy must be restarted afterwards.